For a voice-controlled kitchen speaker, silence is awkward. Its developer wants it to play a short chime at the moment Claude goes off to look something up online, and has been guessing that moment by matching phrases like "I'll check" in the reply.

A streamed Messages API response marks the moment explicitly. When Claude calls the web search tool, a `content_block_start` event (the event that opens each block of the reply) arrives with a block of type `server_tool_use`. This one comes from a `claude-opus-5-6` stream:

```sse
event: content_block_start
data: {"type":"content_block_start","index":1,"content_block":{"type":"server_tool_use","id":"srvtoolu_014hJH82Qum7Td6UV8gDXThB","name":"web_search","input":{}}}
```

The speaker should chime when the block's `type` is `server_tool_use` and its `name` is `web_search`. The query is not available at that point, because `input` starts as an empty object and fills in through later events. The `id` is worth saving, since the results block refers back to it.